Video to Text, Pagespool's transcription plugin in the Claude marketplace, includes two components. The first is "Pagespool for Video Transcription", which connects to api.pagespool.com. The second is named video-to-text, and it transcribes a video to text as a clean transcript with times and speakers, or as subtitles (SRT).